Marisol runs a small online shop that sells handmade candles. She pays for search advertising and tracks visits to her site, but she has no budget for another analysis tool, and she prefers software whose code is open. She already uses Claude and wonders whether something there can work with her advertising and traffic data.

Flai Google fits those conditions. It is a plugin listed in the Claude marketplace, described there as "Free, open-source Google Analytics and Google Ads analysis." The maker is FlaiData, and the listing places it in two categories, Marketing and APIs. Because it is free and open-source and covers both Google Analytics and Google Ads, it matches what Marisol needs. To get it, she opens the listing at https://claude.com/marketplace/plugins/flai-google and selects "Add to Claude," which opens in a new tab.